The graphing skill belongs to the claude-tag-data-viz plugin in Anthropic's GitHub repository anthropics/claude-tag-plugins. It composes polished charts from tabular data with chartkit, a set of plotting primitives that ships with the skill. Its description names timeseries, bar, line, area, pie and scatter charts, and adds "anything else the data calls for". Output comes as PNG, SVG, or self-contained interactive HTML. The skill is meant to be used when a user asks to chart, graph, plot, or visualize data and wants something better than raw matplotlib defaults.